**Where the account, role and portal URL go in an AWS config file**

An administrator who has an AWS access portal URL, an account ID and a role name, and who wants Claude Desktop on 3P to reach Amazon Bedrock through IAM Identity Center and the AWS CLI, splits the values across a session block and a profile block:

```ini
[profile claude-desktop]
sso_session = corp
sso_account_id = 123456789012
sso_role_name = ClaudeDesktopAccess
region = us-west-2

[sso-session corp]
sso_start_url = https://d-xxxxxxxxxx.awsapps.com/start
sso_region = us-east-1
sso_registration_scopes = sso:account:access
```

`sso_session = corp` points to the `[sso-session corp]` block. Here `sso_region` is `us-east-1` while `region` is `us-west-2`. Together the blocks define the named profile `claude-desktop`.